**I SSH into a dev box from iTerm2, select text in Claude Code fullscreen, and my clipboard stays empty. What gives?**

iTerm2 is probably blocking the copy. Over SSH, Claude Code's fullscreen rendering (a research preview) falls back to OSC 52 escape sequences to put a selection on your clipboard, and some terminals block OSC 52 by default. iTerm2 is one of them.

To allow it, open iTerm2's Settings → General → Selection and turn on "Applications in terminal may access clipboard". Alternatively, running `/terminal-setup` in iTerm2 enables that option for you. Claude Code shows a toast after each copy stating which clipboard path it took, so you can confirm that OSC 52 is the one in play.